**Strict grading for re-run cases**

Strict is the default rule for choosing a grade when an eval runner for the Claude API re-runs whole failed cases. Under it, a case that passed only on retry counts as a fail. A runner that re-runs cases needs an explicit decision about which attempt's grade lands in the results, and strict applies unless another rule is deliberately chosen. Whatever grade is kept, the usage of every attempt is counted, not only that of the graded one.